Keeping a developer's checkout and git index untouched while a security fix is drafted is done by working in a scratch copy of the repository. The fix is then checked by separate agents that did not write it: they weigh the project's tests against the change and read the diff afresh to spot anything new it could bring in. The Claude Security plugin for Claude Code follows this process for every fix produced by its "Suggest patches" job.